Calling the Admin API's service account endpoints won't reveal every service account tied to a workspace that runs Claude Managed Agents (beta) sessions. One account is left out of those responses, and it also doesn't appear among the service accounts you created. Anthropic made it, as it does once for each workspace where sessions run. It is the Anthropic-managed service account, identified by a `svac_...` ID.